**I've been testing my MCP server from Claude Code all week. If I bolt an MCP App UI onto one of the tools, am I going to break that setup?**

Your Claude Code setup keeps working. Adding an MCP App, which is interactive UI that the server supplies for a tool, leaves the server usable from Claude Code as a text-only client. With the dice quickstart server, `claude mcp list` still shows `quickstart` connected, and the same `claude -p` prompt still calls `roll_dice` and reports the rolls.

Expect two things. Claude Code won't render the UI. And if the tool now returns `structuredContent`, the `tool_result` in `stream-json` output is that JSON object as a string instead of your `content` text.